**Span events in Bedrock session listings**

*`span.*` types for Bedrock Managed Agents events: what's the full set?*

Five are listed for the beta List Events endpoint on Amazon Bedrock (`GET /anthropic/v1/sessions/{session_id}/events`). Two relate to model requests:

- `span.model_request_start`
- `span.model_request_end`

Three relate to outcome evaluation:

- `span.outcome_evaluation_start`
- `span.outcome_evaluation_ongoing`
- `span.outcome_evaluation_end`

All five appear among the values of the `types[]` filter. Keep in mind that the outcome evaluation spans reference the `outcome_id` of a `user.define_outcome` event, and Amazon Bedrock does not support outcomes: a request that sends `user.define_outcome` fails with a 400 error.